**Why new questions stall while an old one finishes**

Surveyors at a mapping firm notice that, during an update, one colleague's long lookup carries on while everyone else's new requests from Claude go unanswered. Their Claude Enterprise MCP tunnel runs on a single Docker Compose host.

This follows from how the tunnel client, one of the two containers created again during a change, shuts down. Once it begins stopping, it refuses new requests and gives the calls in progress up to 60 seconds to end. The host accepts nothing new until those calls end and the replacement tunnel client connects.

The no-gap procedure avoids the pause by starting a second Compose project from the same directory before the first is stopped. It requires a tunnel below its tunnel client limit; no services beyond `setup`, `mcp-proxy` and `tunnel-client`; no `name`, `networks`, `ports`, `container_name` or named volume; and MCP servers that don't use the first project's Docker network.